A runner count of 0 and a firing alert can come from Prometheus scrape targets that carry no `namespace` label. For a fixed fleet of Claude Code self-hosted runners (public beta, Team and Enterprise plans), such targets require deleting both the namespace matcher and the namespace label, which leaves:

```yaml
expr: (count(claude_code_self_hosted_runner_info) or vector(0)) < 2
labels: {severity: critical}
```

Where targets do have the label, swap the default `claude-runners` for your namespace in those two places and duplicate the rule per extra namespace. The rule in question is `ClaudeRunnersBelowFloor`, which reports lost runners.